Student-facing text and full activity narratives from a curriculum lesson must not be copied word for word, so the `k12-lesson-plan-creation` skill in anthropics/k12-teacher-skills has Claude throw them out. What it keeps for a math plan is the names and order of activities, the problem types and unknown positions addressed, and explicit discourse moves. These come from one lesson, chosen by grade-level match first from `find_curriculum_lessons(caseIdentifierUUID=<uuid from step 1>, author="Illustrative Mathematics")`, which takes the resolved standard's identifier. A single Learning Commons Knowledge Graph call, `find_materials_for_lesson(lessonIdentifier, materialSource=["lesson", "activity"])`, returns that lesson's overview and activity materials.